The computer use tool, which lets Claude see and operate a desktop through screenshots, mouse actions and keyboard input, executes on the client side. Your application performs every action in an environment you control, so the screenshots, clicks, keystrokes and files from a session are captured and stored there, not by Anthropic. Anthropic still handles part of the data: the screenshot images and action requests included in an API call are processed in real time as part of that call. How long those requests are retained is set by Anthropic's API and data retention policy.